"All 12 criteria met: revenue projections use 5 years of historical data, ..." is the kind of sentence that accompanies a grading verdict in Claude Managed Agents (beta). It lets a person reviewing an outcome (a rubric-graded task) read why an evaluation ended as it did. The same event identifies itself with an `id` such as `sevt_01jkl...` and records a `processed_at` time such as `2026-03-25T14:03:00Z`. The text is the `explanation` field of the `span.outcome_evaluation_end` event.